Up to 16,384 characters are available for a summarization prompt of your own when you ask Claude to condense a conversation through on-demand compaction, which is in beta under the `compact-2026-09-04` header. Write it as a complete prompt, since nothing from the API's default prompt remains once yours is supplied and isn't blank. If the built-in prompt suits your application, send only `{"type": "summarize"}` and the API uses it. The custom text goes in `instructions`, a field of the `compaction` request parameter.